Dynamic workflows is a feature of Claude Managed Agents that lets an agent write workflows and start workflow runs. A workflow is a program that the agent writes to run many agents and combine what they return, and a workflow run is one execution of that program. The feature's release status is beta, and that status is the same on every model. No model offers dynamic workflows outside of beta.